A systems administrator has a symbolic link whose name contains a bracket, and she lists that name in an allow rule of Anthropic Sandbox Runtime (srt). She wants to know whether srt will take the entry as that path.

srt reads an entry holding `*`, `?`, `[` or `]` as a pattern, and also as a path when the part with those characters exists. Denies and allows test existence differently.

For an allow, the path has to be there as itself. If any component, from the first one with such a character on, is a symbolic link, the entry is a pattern only, and that is her case.

For a deny, a symbolic link of that name counts as existing, and so does a path that cannot be looked at. Beneath a directory that cannot be searched when the command is wrapped, `/locked/*.pem` is also taken as the path it spells and denied.